**Simulator access setting in the Claude desktop app**

Simulator access is something you can turn off yourself in the settings of the Claude desktop app. Doing so takes away Claude's simulator tools, which Claude Code Desktop uses to control a simulated iPhone or iPad, for example by tapping, typing, and taking screenshots. These tools belong to the iOS Simulator pane, a public beta on macOS for Pro, Max, Ultra, Team, and Enterprise plans. The pane isn't available in Enterprise organizations with a HIPAA configuration enabled, or with a third-party provider.